While Claude tailors a sales plugin for her team, Lucia expects a message each time it finds a connection for one of their tools: one for the project tracker, another for chat. No such running commentary arrives, and she wonders if the search happened at all.

The cowork-plugin-customizer skill, published in Anthropic's knowledge-work-plugins repository, asks for this. In Phase 4, where Claude searches for MCPs to connect the tools identified during customization, the skill tells Claude to collect all MCP results and present them together in the summary output, not one at a time during the phase. Lucia will see the results at the end, in the summary, which lists the MCPs connected during setup and any she should still connect, with instructions on how to connect them.